A per-group cost total for a Claude apps gateway is something you compute yourself, from events that you retain in your log pipeline because the gateway doesn't keep them. With spend logging by group set up (Claude Code v2.1.327 or later on gateway replicas and developer machines), group the events by `billing_group` and add their `cents` values, which are estimates in US cents. Each event also carries `request_id`, `sub`, `model`, and token counts such as `input_tokens` and `output_tokens`. Look for them in the gateway's audit log under this event name:

```json
"evt":"spend.metered"
```